Onboarding automation can place an engineer in the right Claude Platform workspace without anyone opening the Console's Members page. Using Admin API credentials, such as an `org:admin` access token in `ANTHROPIC_AUTH_TOKEN` with `ANTHROPIC_API_KEY` unset, lead with the `wrkspc_` ID and name the other two values:

```python
import anthropic

client = anthropic.Anthropic()
added = client.organization.workspaces.members.add(
    "wrkspc_01JwQvzr7rXLA5AGx3HKfFUJ",
    user_id="user_01WxYzAbCdEfGhJkMnPqRsTu",
    workspace_role="workspace_developer",
)
print(added.user_id, added.workspace_role)
```

This is `client.organization.workspaces.members.add` in the Anthropic Python SDK, and reading `user_id` and `workspace_role` from its result shows who was added and in which role.